A parent company owns two mobile-game brands, and each has its own Anthropic organization. To save effort, a shared infrastructure engineer wants to connect one Amazon S3 bucket to the first brand now and hand it to the second brand next quarter.

That plan doesn't fit customer-owned storage, the Enterprise Frontier Safeguards beta feature that keeps a workspace's Sealed Safety Data in your own bucket. The first use ties the bucket, its name, its key, and its roles to one Anthropic organization. Any of these counts as first use:

- selecting the bucket for a workspace and saving
- creating a workspace with the bucket
- the first attach request that succeeds in the Admin API

Treat that tie as permanent. The engineer shouldn't count on the second brand's organization reusing the bucket, the name, the key, or the roles for customer-owned storage.